Sharing a parent organization with a Claude Console organization that has Enterprise Frontier Safeguards (beta) doesn't pass activity recording along, and the parent itself doesn't receive it through that relationship either. What does extend it is a link on the same Verification Portal profile, for eligible organizations. Inside the organization that has Enterprise Frontier Safeguards, the customer has no self-service way to stop the recording. Both rules concern the Compliance API on Claude Platform.